Hollis develops a remote MCP server for a concert venue. Half of its tools, such as browsing upcoming shows, work for anyone. The other half, such as viewing purchased tickets, depend on the person's account. Right now everyone faces a login before doing anything in Claude, and casual browsers give up.

Lazy authentication for Claude connectors fits this split. It lets people use the tools that don't need their account right away, and it asks them to sign in only when Claude reaches a tool that does need their account. Someone asking what is playing on Friday gets an answer with no login, and the sign-in request comes later, when they ask about their own tickets. Hollis should keep in mind that Claude requires a `401` response to start sign-in and ignores a `WWW-Authenticate` header on a `200` response.